Two invented user messages, each followed by a reply in the required `<response>` format, made up Claude's output in Anthropic's IT support example. No real employee had asked anything. The purpose was to confirm that Claude understood how to use the knowledge base entries supplied in the prompt. A retrieval-grounded prompt, meaning one that bases Claude's answers on a fixed information set, can request such a check in its final line by telling Claude to write test questions for itself and answer them from the knowledge base.